`ANTHROPIC_API_KEY` in `.env` is where the self-hosted Claude Managed Agents Compose stack, a development setup, gets its Claude API key. If the Claude API rejects that key, the readiness check answers `not_ready` with `upstream` failed. Correct the value in `.env` and bring the stack up again from the terminal kept for `docker compose`. Compose uses the shell's value whenever the shell also sets the variable, so clear it first in that case:

```bash
unset ANTHROPIC_API_KEY   # only if your shell sets it
docker compose up -d
```